Claude for Government skips a sign-in rule in two situations, and a badge on the rule's status line shows which one applies. If the organization that the rule sends people to has been deactivated, the badge reads **target deactivated**. If the thing the condition names is gone, such as a domain no longer among the tenant's verified domains, the badge reads **stale value**. To see when a rule most recently matched a person, check the same line for **Last matched**, which shows as **Never matched** for a rule with no match so far.